# Four mistaken assumptions about the Claude buttons and their beta status

**"A button is only markup, so the beta warning is about something else."**

The Claude sign-in button and the Claude Linked billing button are part of Claude Platform OAuth, and that whole feature is a Beta Service: prerelease software. A click on either button starts a Claude Platform OAuth flow, so the warning covers what the button leads to.

**"Once the integration works, it will keep working unchanged."**

During the beta, Anthropic can change endpoints, parameters and behavior. The warning also says that the service might not be suitable for production use, which a team should weigh before showing the buttons to all of its users.

**"The Commercial Terms of Service are the only document involved."**

Claude Platform OAuth is provided under the developer's agreement with Anthropic together with the Service Specific Terms, found at https://www.anthropic.com/legal/service-specific-terms. The Commercial Terms of Service, at https://www.anthropic.com/legal/commercial-terms, are named as an example of that agreement.

**"Sign-in and Linked billing must need differently styled buttons."**

One design serves both. An application that offers signing in with Claude sets the sign-in button among its existing sign-in choices and points it at the back-end route that starts the sign-in (`/auth/claude` in Anthropic's sample). An application that offers Linked billing shows the same-looking button with the words "Link your Claude organization" and points it at the back-end route that starts the approval (`/claude/billing/link` in the sample). The class `claude-button` and the inline logo are identical in both samples, and each needs the Claude button CSS.